Two hours is the lifetime given to the session token in the Next.js samples for the Zoom Video SDK in the partner-built Zoom plugin for Claude (Anthropic's knowledge-work-plugins repository). That window is counted from an issue time set 30 seconds before the present moment, not from the present moment itself. The code converts `Date.now()` into whole seconds and subtracts 30 with `Math.floor(Date.now() / 1000) - 30`, storing the result in the JWT claim `iat`. The expiry, computed as `iat + 60 * 60 * 2`, goes into the claim `exp`.